**We catch the `400` for bad customer IDs around `client.messages.create` in Python. Will the same approach protect our Message Batches jobs?**

Only partly. A direct Claude API request with an invalid user profile ID (the `uprof_` value that identifies an end customer) is rejected immediately with a `400` of type `invalid_request_error`.

Creating a message batch is more lenient. Unless the workspace has a user profile attached, batch creation checks only the ID's format. A well-formed ID that would fail the rest of the check, such as one from a different organization, still gets its batch created. Each request in the batch then fails with an `errored` result that contains an `invalid_request_error`. Your batch code has to inspect the individual results as well as the create call.